# A fixed file name in a home-made backup habit

For years, a museum's audio-tour developer has saved database copies under one unchanging name, unencrypted. Now the tour-writing agents on self-hosted Claude Managed Agents are due for an upgrade to 0.20.0, and the habit has two flaws.

First, a dump contains all session history in plain text, so the pre-upgrade backup is encrypted. Second, the `age` encryption tool overwrites an existing file, so the output name has to be unused.

On Kubernetes and on Docker Compose, the `pg_dump` output is piped into the same final stage:

```bash
age -r "$(cat cma-backup.agepub)" -o cma_server-<old-version>.dump.age
```

Here `cma-backup.agepub` is the public half of the backup key, kept in the current directory, and `<old-version>` is the number of the release being replaced. If a file with that name is already present, pick another name before running the command.